**Recursive deletes on shell variables under the Claude Code auto mode classifier**

The auto mode classifier, the model that reviews Claude Code actions for you, blocks recursive forced deletes like these when the variable isn't assigned in the conversation it sees:

```
rm -rf "$VAR"
Remove-Item -Recurse -Force $dir
```

A glob rooted at such a variable is blocked too, because the classifier can't tell what would be deleted. Naming the exact path clears the block, as does Claude re-running the delete with the resolved literal path. A glob directly under the variable, as in `rm -rf "$VAR"/*`, is a critical path.